When a customer success manager clicks "Forward bug reports to engineering team" in the chat, the right function has to run with the values that the agent already chose. Aisha, the developer, was about to write a long switch statement for this.

The email-agent demo in the anthropics/claude-agent-sdk-demos repository handles it with one method. In its Actions Specification (v2), the TypeScript method `ActionsManager.executeAction(instanceId, context)` looks up the action instance (an operation with pre-filled parameters) and finds its template (the reusable pattern that holds the handler) by `instance.templateId`. Then it runs:

```typescript
context.log(`Executing action: ${instance.label}`);
result = await template.handler(instance.params, context);
```

The `context` argument is the `ActionContext` that handlers use for operations such as `sendEmail` and `log`. The method returns the `ActionResult`, an object with fields such as `success` and `message`. Aisha passes the clicked button's `instanceId` and needs no branching per operation.